**Decision guide: which Claude Code telemetry event answers the question?**

Claude Code's OpenTelemetry export contains several events that touch on permissions and connections. Pick by the question being asked.

**"When did someone switch permission modes, and why?"** Use `claude_code.permission_mode_changed`. It is logged for some mode changes: `Shift+Tab` cycling, an SDK `setPermissionMode()` call, approving a plan in the terminal, or leaving auto mode because it's no longer available. `from_mode` holds the previous mode (for example `"default"`, `"plan"`, `"acceptEdits"`, `"auto"`, or `"bypassPermissions"`), and `to_mode` holds the new one. `trigger` gives the cause, such as `"shift_tab"`, `"exit_plan_mode"`, or `"auto_gate_denied"`, but it is absent for some changes, including ones the SDK makes through `setPermissionMode()`.

**"Which mode was each tool call checked in?"** Use the `permission_mode` attribute on the `tool_decision` event, which requires Claude Code v2.1.301 or later. The mode-change event covers only some changes, so it is the wrong basis for grouping calls.

**"Which tool calls were refused?"** Use `tool_decision` again. The separate `claude_code.safety_event` isn't sent by v2.1.312 and later.

**"Why are an MCP server's tools unavailable?"** Use `claude_code.mcp_server_connection`, logged on connect, disconnect, or connection failure. Its `status` is `"connected"`, `"failed"`, or `"disconnected"`. Alongside it come `transport_type` (such as `"stdio"`, `"sse"`, `"http"`), `server_scope` (such as `"user"`, `"project"`, `"local"`), `duration_ms`, `is_plugin`, and an `error_code` when the connection failed.

**"Which server failed, and with what message?"** Stay with the same event, but set `OTEL_LOG_TOOL_DETAILS=1`. Without that variable, neither `server_name` nor the full `error` message is included.